**We run Claude Code on Microsoft Foundry, and a colleague said none of the stream watchdogs apply there. True?**

Not true. Claude Code's event-level watchdog runs on every provider, Microsoft Foundry included. It tracks the response events in a streaming model response and aborts the stream when none parse, with a default timeout of 300 seconds.

Your colleague may be thinking of two other timers, the first-byte deadline and the byte-level watchdog, which don't run on Microsoft Foundry or Google Cloud's Agent Platform. On connections other than Amazon Bedrock where the byte-level watchdog does run, arriving bytes can also reset the event-level watchdog for a limited time. That extension doesn't apply on Foundry.